The use-case-triage skill in Anthropic's ai-governance-legal plugin (claude-for-legal repository) changes where it reads and writes when matter workspaces are enabled and a matter is active. It has Claude load that matter's `matter.md` for matter-specific context and overrides, and write outputs to the matter folder:

```
~/.claude/plugins/config/claude-for-legal/ai-governance-legal/matters/<matter-slug>/
```

Claude is told never to read another matter's files unless the `Cross-matter context` setting is `on`.